**Q: Honestly, I've been ignoring every event that starts with `span.` in my Claude Managed Agents stream, since they looked like noise. Now my manager wants usage numbers. Did I filter out something important?**

Yes, one of them is exactly what you need. Usage in Claude Managed Agents lands on `span.model_request_end` events. A client that tracks usage watches the session's event stream for that event type and reads the figures from it.

Let `span.model_request_end` through your filter and add a branch for it in the same loop that handles status and tool events. It is not an exit condition, so record the usage and keep reading. Also make sure the stream is open before you send the kickoff event that starts the work.